Luis renders exported Claude conversations for his support team and wants a small marker beside any reply that had something taken out on the way. He has been trying to guess from odd gaps in the wording.

Guessing is unnecessary with Get chat messages in the Claude Compliance API, `GET /v1/compliance/apps/chats/{claude_chat_id}/messages`. Each text block carries a boolean named `thinking_redacted`, which defaults to false. It is true when content enclosed in the assistant's internal-reasoning tags, or the tag markup itself, was removed from `text` during export.

Such removal never occurs with the field false, so a false value tells Luis that no reasoning content or tag markup was stripped from that block. The field is always false on human messages, which means his marker can only appear on assistant replies.